An engineer at a furniture retailer calls Claude Sonnet 5.6 through the Bedrock InvokeModel API for a design-advice chat. She wants light work on colour questions and more on full room layouts within one conversation. Per-message `effort`, a beta set through `output_config` on a system message, covers this, and on InvokeModel its beta value belongs in the request body's `anthropic_beta` array:

```json
{
  "anthropic_beta": ["mid-conversation-output-config-2026-07-01"]
}
```

The two Bedrock routes have different model lists. InvokeModel supports Claude Opus 5.6, Sonnet 5.6, Fable 5.2, Mythos 5.2, Fable 5.1 and Opus 5.5. Claude in Amazon Bedrock supports Claude Fable 5.1, Mythos 5.1 and Opus 5.5. Only Claude Fable 5.1 and Claude Opus 5.5 appear on both. Her Claude Sonnet 5.6 chat is covered through InvokeModel, whereas Claude Mythos 5.1 is listed only for Claude in Amazon Bedrock.